**Do bundled files load as soon as an Agent Skill activates?**

*My skill ships with a few scripts, several reference docs and a big lookup table. Once it's triggered, does all of that land in front of the agent at once?*

It doesn't. Those files count as resources, the third and last level of progressive disclosure in Agent Skills, which is the approach of pulling in detail only as a task calls for it. Activation loads the `SKILL.md` body. Files such as the ones in `scripts/`, `references/` or `assets/` are loaded separately, as needed, and only when they are required. So a lookup table in `assets/` or a `references/REFERENCE.md` guide stays unloaded if the current task has no use for it.